**`IZoomVideoSDKLiveTranscriptionHelper` (Zoom Video SDK for Linux)**

`IZoomVideoSDKLiveTranscriptionHelper` is the Live Transcription Helper, which provides real-time speech-to-text and is returned by `getLiveTranscriptionHelper()`. The singleton-hierarchy guide in the partner-built Zoom plugin (anthropics/knowledge-work-plugins) checks `canStartLiveTranscription()`, which returns a `bool`, before calling `startLiveTranscription()`. Transcription ends with `stopLiveTranscription()`. The messages themselves are received by implementing `onLiveTranscriptionMsgInfoReceived()` in the delegate, the object that gets SDK callbacks.

```cpp
IZoomVideoSDKLiveTranscriptionHelper* trans = video_sdk_obj->getLiveTranscriptionHelper();

bool canStart = trans->canStartLiveTranscription();

if (canStart) {
    trans->startLiveTranscription();
}

trans->stopLiveTranscription();
```